**Planning a big burst of traffic on Claude Platform on AWS. Will requests cut off the instant we touch our budget number?**

No. Treat both the usage tier's monthly spend cap and any spend limit you set yourself as approximate stopping points. Spend is calculated at list prices, and it can take about 2 hours to reflect recent usage. During that lag, requests can keep succeeding after your real usage has already passed the cap or limit.

That extra usage is billed. A burst that crosses the line can therefore cost more than the number you configured before requests start failing (HTTP 429 for the tier cap, HTTP 400 for your own limit), so allow for roughly two hours of traffic when picking the amount.